**Platform-native providers, and where Okta stands**

Platform-native providers, in Workload Identity Federation for the Claude API, are AWS, Google Cloud and Kubernetes. Each makes an identity token available inside the workload's runtime, through a projected file or a local metadata endpoint. Okta is outside this group and delivers nothing to the runtime. A workload that federates through Okta must call Okta's token endpoint itself, receive a signed JSON Web Token (JWT), and pass that JWT to the Anthropic SDK as the identity token.